# How to keep progress updates flowing in a Python agent

Progress updates are short notes from Claude between tool calls, suited to a status line. Their display setting is in beta on select models. These steps use the Messages API, the Python SDK and Claude Opus 5.5.

**1. Turn on the display.** Pass `"updates"` as the `display` value of `thinking`, and list `thinking-display-updates-2026-08-18` in `betas`. The beta goes with each request.

**2. State when you want notes.** The system prompt is the place to ask for more of them. Useful moments to name include the start, before any tool runs, and the end of the task.

**3. Print the updates, then store the response intact.**

```python
response = client.beta.messages.create(
    model="claude-opus-5-5",
    max_tokens=16000,
    thinking={"type": "adaptive", "display": "updates"},
    betas=["thinking-display-updates-2026-08-18"],
    system="Give a progress update before the first tool call and at the end.",
    tools=tools,
    messages=messages,
)

for block in response.content:
    match block.type:
        case "thinking" if block.thinking:
            print(f"Update: {block.thinking}")
        case "tool_use":
            print(f"Tool call: {block.name}")
        case "text":
            print(block.text)

messages.append({"role": "assistant", "content": response.content})
```

Here `client` is `anthropic.Anthropic()`, and `tools` and `messages` are your tool definitions and conversation. The last line adds every block to `messages`. An update is a thinking block, so it goes back on the next request along with the rest, followed by your tool result.

**4. Add a fallback for silent stretches.** Claude Opus 5.5 may still go quiet in a turn despite step 2. Tally the tool-calling steps that produced no note, and use that tally to decide when to send a turn-scoped system message that requests an update.